`/effort` sets the model effort level in Claude Code. Version 2.1.72 (March 10, 2026) simplified the levels to low, medium, and high, removed max, and gave the three levels the symbols ○ ◐ ●. Resetting to the default used this form:

```
/effort auto
```

Version 2.1.73 (March 11, 2026) then let `/effort` work while Claude was responding, matching the behavior of `/model`.